**Q: I keep mixing up the one-page outputs in the investment-banking plugin of Claude for Financial Services. What drafts what?**

Two skills in the investment-banking plugin of Anthropic's Claude for Financial Services repository produce single pages. The strip-profile skill, run with `/one-pager`, writes one-page company profiles for pitch books. The teaser skill, run with `/teaser`, writes anonymous one-page company teasers.

Longer deal materials come from three others. The cim-builder skill (`/cim`) drafts Confidential Information Memorandums, or CIMs. The pitch-deck skill populates pitch deck templates with data, and datapack-builder builds data packs from CIMs and filings. Those last two, pitch-deck and datapack-builder, have no slash commands.